**I assume removing a tag from a Claude project through the Admin API needs its own delete endpoint. Which one is it?**

Removal goes through the same endpoint that sets tags. The Admin API's project tags beta (beta header `ce-project-tags-2026-10-09`) has two endpoints for the tags on a project, and both are under `https://api.anthropic.com/v1/organizations/apps`:

```
GET  /projects/{claude_project_id}/tags
POST /projects/{claude_project_id}/tags
```

The `GET` request is Get Project Tags, which reads the tags that the project has. The `POST` request is Update Project Tags, and you use it both to set tags and to remove them. Replace `{claude_project_id}` with the ID of the project that you want to read or change.